An engineering manager has been asked to write a one-paragraph inventory of a pipeline plugin his team is considering, and he needs every piece it ships with, named exactly.

The marketplace listing for the Vouch plugin, under "What's included", names ten items in two groups. The first group holds seven: vouch-init, vouch-promote, vouch-resume, vouch-run, vouch-status, vouch-verify and vouch-witness. The second group holds three: vouch-adversary, vouch-judge and vouch-stage.

Some items in the first group rely on the second. vouch-run spawns the vouch-stage subagent to do each stage's work and can optionally call vouch-adversary on Claim objects, while vouch-verify runs the vouch adversary against a list of Claims. vouch-judge compares two candidates and returns a winner verdict. His inventory can list the seven, then the three, keeping the grouping that Vouch's listing uses.